A woman who runs a small landscaping company uses Claude most days and wishes it could see her bank account, so that she could ask about her money in the same place where she does her other thinking. She banks with Grasshopper Bank.

The Claude marketplace on claude.com lists a connector named Grasshopper Bank, with the tagline "Query and analyze your financial data". It is an MCP server, the piece that links Claude to an outside system, and in this case it connects Claude to the user's banking data. The listing describes the result as AI-powered access to account information, transactions and other insights. To set it up, she opens the Grasshopper Bank page in the marketplace and selects "Add to Claude".